Staff at a public library's e-book service quietly re-sort the automated queues every afternoon. Their current classifier returns a label and nothing more, so when a patron's message about a stalled download is filed under account access, nobody can tell whether the choice made sense.

Many traditional machine learning models give little insight into their decision-making. Routing the tickets with Claude through the Claude API addresses this, because Claude can give a short explanation of each classification. The developer asks for that explanation along with the category and shows both to the staff.

The explanation does two jobs. It helps the team trust the automation, since they can read why a message went where it did. It also helps them adjust the automation when needed, for instance when the stated reasons reveal that two categories overlap.